**Switching a Claude or Claude Console organization to a different identity provider**

The identity provider (IdP) switch procedure moves a Claude or Claude Console organization from one IdP, the service that authenticates users for single sign-on (SSO), to another. Its steps are designed to preserve user access and avoid disruption during the migration. The procedure applies only to organizations that already have SSO configured. An organization setting up SSO for the first time follows the standard SSO setup process instead.